Marco has inherited an application he did not write. Every time he shows an assistant one file, its suggestions ignore the three other modules that depend on that file. He needs advice that takes the whole system into account.

Anthropic named this situation, large-scale code analysis, as a use case when it announced the 1M token context window for Claude Sonnet 4 on August 12, 2025. The approach is to load the entire codebase into the request, including source files, tests and documentation. With everything in view, Anthropic said, Claude can understand the project's architecture, identify cross-file dependencies, and suggest improvements that account for the complete system design. For Marco, that means sending the repository as a whole rather than one file at a time.